The AI Fluency behaviors are known as the 4 Ds: Delegation, Description, Discernment, and Diligence. They describe what fluent use of Claude Cowork looks like, which gives a rollout team a target to coach toward. Claude Academy links to the framework from the team-training resources on its "Set up and govern Cowork" page.